Invalidated thinking blocks in a Claude Fable 5.1 agent loop can be traced to a harness that tidies its own reminders between requests. Suppose the harness rewords the reminder it sent three turns ago, or drops it from `messages`. The Claude API treats either change as an edit to earlier turns, and the thinking blocks that followed the reminder are no longer valid. The rule covers turn-scoped system messages, the beta `role: "system"` entries with `clear_at: "next_user_message"` enabled by the header `mid-conversation-system-clear-at-2026-08-21`.